Four rotation values are possible for a raw video frame in the Zoom Video SDK for Windows: 0, 90, 180 and 270, returned by `GetRotation()`. The frame's dimensions come from `GetStreamWidth()` and `GetStreamHeight()`, and further details come from `GetSourceID()`, `GetTimeStamp()` and the boolean `IsLimitedI420()`. For reference counting, the frame offers `CanAddRef()` and `AddRef()`, both returning `bool`, and `Release()`, returning `int`. These are all members of `YUVRawDataI420`, as shown in the partner-built Zoom plugin's Windows reference in anthropics/knowledge-work-plugins.

```cpp
// data is a YUVRawDataI420*
unsigned int w = data->GetStreamWidth();
unsigned int h = data->GetStreamHeight();
unsigned int rotation = data->GetRotation();
bool canRef = data->CanAddRef();
```